`terminal_type` is a string field in each record of the Claude Code Usage Report, the daily aggregated metrics returned by the beta Claude API endpoint `GET /v1/organizations/usage_report/claude_code`. It names the type of terminal or environment where Claude Code was used. The example response gives it this value for a user's record:

```json
"terminal_type": "iTerm.app"
```